**Q: I saw people mention a Claude Security update in late October 2026 but missed the announcement. What did Anthropic actually ship?**

On October 21, 2026, Anthropic posted an entry in its Claude changelog for a beta version of Claude Security, headlined "Claude Security keeps scanning as your code changes." The entry described three things the new version does. It follows a team's repositories while the code in them changes. It tracks each finding, meaning an issue that a scan has reported, until that finding is fixed. And it connects to other tools by API and by MCP, the Model Context Protocol. The changelog listed the release under the Security department and the Enterprise account type.